Project tags are a beta feature on Claude Enterprise plans that labels Claude projects with codes an organization already uses, such as a work breakdown structure (WBS) code, a charge code, or a client-matter number. After a project is tagged, most of the spend in it can be seen by tag, either in organization settings or through the API. The feature works only inside projects. Any work done outside a project receives no tag.